**Base directory of a Claude Code rule**

The base directory is the folder that Claude Code resolves a rule's `paths` glob patterns against; every pattern in the field is relative to it. Which folder it is depends on the kind of rule:

- **Project rules**: the directory that contains the rule's `.claude` folder.
- **User-level rules** (personal rules in `~/.claude/rules/`): the session's primary working directory.

For a project rule at `your-project/.claude/rules/testing.md`, the base directory is `your-project/`, so the pattern `src/**/*` refers to files under `your-project/src/`.